A hiking-trail guide app keeps a setup notebook for new engineers, and one cell should show which Claude models Amazon Bedrock offers. So far that cell is a pasted screenshot that nobody updates.

Boto3, an AWS SDK for Python, can fetch the list live. Create a client for the `bedrock` service, call `list_foundation_models` filtered to the provider `anthropic`, and read `modelId` from each entry in `modelSummaries`:

```python
import boto3

bedrock = boto3.client(service_name="bedrock")
response = bedrock.list_foundation_models(byProvider="anthropic")

for summary in response["modelSummaries"]:
    print(summary["modelId"])
```

What prints are base model IDs, such as `anthropic.claude-opus-5`, for all Claude models available through Bedrock. In most AWS regions a base ID alone fails with HTTP 400 when used in a request. Call the model with an inference profile ID, which adds a routing prefix: `global.anthropic.claude-opus-5`.